The fsi-strip-profile skill gives Claude different chart instructions depending on the length of the strip profile, the company profile it builds with PptxGenJS. Multi-slide profiles should include 2-3 actual PptxGenJS charts, never placeholder divs or static images. Single-slide profiles should present financials in tables, which the skill describes as more space-efficient, and a chart is added only if it replaces the table. The skill belongs to the investment-banking plugin in Anthropic's anthropics/financial-services GitHub repository.